nf-core/sarek 3.7.1, a variant-calling pipeline run with Nextflow, has a test command that combines the `test` and `docker` profiles and sends its results to a folder named `test_sarek`:

```bash
nextflow run nf-core/sarek -r 3.7.1 -profile test,docker --outdir test_sarek
```

According to the sarek reference in Anthropic's Bio-Research plugin, this run is expected to take about 20 minutes. It creates aligned BAM files and variant calls.